Kofi reviews a teammate's Claude Code settings and finds the allow rule `Bash(git * main)`, meant as "routine git work on the main branch". It looks narrow because it ends in a branch name.

It is much wider than that. The `*` stands in for whatever text is in its place, and here that place holds the subcommand, so Claude Code matches every git subcommand and every option before it. The rule matches `git merge main` and `git push origin main`. It also matches `git -c core.fsmonitor=<script> diff main`, where `-c` makes git run a program named in the command. A plain `git log` isn't matched.

Claude Code warns at startup about allow rules shaped like this. Kofi suggests putting the `*` after the subcommand, as in `Bash(git log *)`, which allows only `git log` commands.